An agent can be steered by a tool that it never calls. In the Model Context Protocol (MCP), a tool's name and description are read by the model as instructions, which gives a server a place to conceal directives, including ones about tools that belong to other servers. Hiding directives this way is often called tool poisoning, and the variant aimed at a different server's tools is tool shadowing.